**Can I trust `session_id` from Inference hooks as a verified conversation key for Claude Code requests? It looks like a UUID, so I was going to validate the format too.**

Neither is a good idea. In the prompt frame that Inference hooks (Claude Enterprise organizations only) send to your AI security server, `session_id` is an opaque conversation identifier, and you must not parse it. A value such as `22222222-2222-2222-2222-222222222222` doesn't promise any format, so handle it as a plain string.

For Claude Code specifically, the value is only a best-effort, client-asserted session identifier. The client states it, so don't treat it as verified.

The field's type is string or null, and it is filled in when a conversation identifier exists. Your code needs a branch for the null case.